**Q: My team already runs phone agents on Synthflow, and I'm curious how much of that work I could do from my AI assistant. What does the connector actually cover?**

According to its Claude marketplace listing, the Synthflow connector brings your Synthflow workspace into your assistant. Synthflow is the service for building and operating AI voice agents that make and take phone calls, and the listing names five kinds of work you can do through the connector:

- Create and configure voice agents.
- Manage the agents' actions.
- Organize knowledge bases, phone numbers and contacts.
- Review calls and analytics.
- Run agent simulations.

The connector reads your workspace data and can also make changes on your behalf, so it covers both setting agents up and reviewing their calls.